A ski resort's lift-and-trail assistant runs on Claude, and the agreed tuning allowance is nearly gone. The last two rounds each brought a clear gain, and nobody has yet tried reorganizing the trail information. The developer's script would simply halt at the limit.

Eval hill-climbing, which improves a Claude app round by round against a fixed eval, closes each round with a decide step. It checks the stopping condition set in the plan approved before the loop began. If the owner asked for check-ins and the interval has been reached, the loop reports and waits. Otherwise it runs another round.

The budget in this step is a guide, not a wall. When the limit approaches with the score still climbing or an obvious idea untried, the right move is to say so and offer an extension rather than stop cold. The resort's assistant meets both conditions.